Claude Opus 4.6 requests need several edits before they suit Claude Opus 5.6 on the Messages API. Remove sampling parameters and the `disabled` thinking type. Replace thinking budgets with an effort level, and set that level explicitly. Change forced tool use to `auto`, then move computer use to the toolset and update your agent loop. Check requests that ask for fast mode, and hold each batch request to 128,000 output tokens. With the advisor tool, use a supported advisor and expect encrypted advice.